**Q: Claude Science in WSL says `The database is on /mnt/*`. Should I just move the folder or delete the database? I need the projects in it.**

Do neither, even if the message says to. The error means Claude Science's data folder is on a Windows drive, which it can't use under Windows Subsystem for Linux (WSL). Since the folder holds work you need, take these steps:

1. If you also use Claude Science in Windows, quit it from its notification-area icon.
2. Before starting Claude Science again, copy the whole folder somewhere safe.
3. Contact Claude support.

The standalone Claude Science app has closed, with access ending on December 16, 2026 (January 8, 2027 for Enterprise). Claude Science is now in Claude.